**A morning PR review while the laptop is shut**

Tomás maintains an open-source charting library and commutes by train with his laptop powered down. He would like the open pull requests reviewed before he reaches his desk. A timer on his own machine is useless for this, since the machine is off at that hour.

Cloud scheduled tasks in Claude Code fit his case. They run in the cloud, which is Anthropic-managed by default, so they are the option for work that should happen even when the computer is off. Tomás sets one up at claude.ai/code/routines.

A clock is only one way to start such a task. A cloud scheduled task can also trigger on API calls or on GitHub events in addition to a schedule, so Tomás is not limited to a fixed morning time.